`claude-artifacts` is the MCP server that Claude uses to publish artifacts from Claude Code. On Claude Code v2.1.337 or later, it can load without an entry in `allowedMcpServers`. Adding it to `deniedMcpServers` isn't a dependable block on publishing, because Claude might still publish with the built-in `Artifact` tool. An administrator who wants Claude to stop publishing artifacts should turn artifacts off for the organization.